A request for per-project chat activity has to present an API key that holds the `read:analytics` scope, on behalf of an organization with a Claude Enterprise plan. In the example call to the beta Claude API endpoint Get Chat Project Usage, the key travels as a bearer token:

```bash
curl https://api.anthropic.com/v1/organizations/analytics/apps/chat/projects \
    -H 'anthropic-version: 2026-10-21' \
    -H "Authorization: Bearer $ANTHROPIC_API_KEY"
```

The shell substitutes the key for `$ANTHROPIC_API_KEY`, and the header that carries it is `Authorization`.